**Q: I've already run gene-level DE between clusters with totalVI. To test the surface proteins, do I just repeat the same call with one extra argument?**

Yes. In the totalVI reference that ships with the scvi-tools skill of Anthropic's Bio-Research plugin, protein differential expression uses the same `differential_expression` call as RNA, with `mode="protein"` added. The grouping column and the two Leiden clusters stay the same:

```python
de_protein = model.differential_expression(
    groupby="leiden",
    group1="0",
    group2="1",
    mode="protein"
)

print(de_protein.head(20))
```

The RNA version is identical apart from leaving out `mode`. The proteins in question are the CITE-seq surface markers, measured as antibody-derived tags (ADT), which totalVI models alongside the transcriptome.